**Q: I'm going for a sticky-note look in the Claude Desktop app's Code tab. Can a Claude Code mod tilt messages, say by 10 degrees?**

A mod can tilt them, but not that far. The `rotate` property is the number of degrees to tilt a message, and it runs from `-3` to `3`. Set it in the `style` object the mod passes to `$.theme.set`, on `UserMessage` for your messages or `AssistantMessage` for blocks of text in Claude's replies:

```javascript
const style = {
  UserMessage: { rotate: 2 },
  AssistantMessage: { rotate: -2 },
}
```

The other keys, `Text`, `Heading`, and `ToolUse`, don't take `rotate`. Message styles require Claude Code v2.1.329 or later in the Code tab, and the terminal, VS Code extension, and mobile app show messages without them.